Tenants report a leak, and a property-maintenance agent on the Claude API looks up the unit, checks contractor availability and books a visit. The eval logs one duration and one cost per episode, meaning one full run of a task. Episodes are slow, and the developer is about to switch models to speed them up.

Those logs can't justify the switch. With per-episode figures alone, a slow tool is indistinguishable from a slow model, and the delay might sit entirely in the contractor lookup. An agentic eval needs a per-call breakdown: tokens, cost and timing recorded for each model call and each tool call. After adding one record per call, the developer can total the time spent in model calls and in each tool separately, and see whether the model or a particular tool is the part to change.